**GKE pods → Claude API via WIF. One-liner to pin the rule to a single GCP project?**

Add a `condition` to the Anthropic federation rule, the Workload Identity Federation (WIF) resource that decides which Google-signed identity tokens can be exchanged for a Claude API access token. Test the project ID claim, substituting your own project:

```text
claims.google.compute_engine.project_id == "my-project"
```

That expression restricts the rule to the nodes of one Google Cloud project on Google Kubernetes Engine (GKE). The pin is meant for tokens requested with `format=full`, so make sure the workload includes that parameter when it asks the metadata server for its token:

```text
GET http://metadata.google.internal/computeMetadata/v1/instance/service-accounts/default/identity?audience=https://api.anthropic.com&format=full
Metadata-Flavor: Google
```

Keep the exact `claims.sub`, `claims.email` and `audience` matches in the rule alongside the condition.